**Which skill handles requests for reusable email operations**

A person chatting with Anthropic's Email Agent Demo might say they often send the same payment reminder to ACME Corp, or that they want TechCrunch and Morning Brew newsletters archived. Such requests fall into four groups: reusable actions for one's own workflows, one-click operations for vendors or customers, automation of repetitive email tasks with the user's own context, and personalized email management tools for business processes. All four are the stated use cases of the demo's `action-creator` skill.